**A Go monitor for a drone-mapping service**

A drone-survey company's Go service watches its flight-planning agent and should flag each time the agent asks a second model for guidance. The first version filtered for tool calls and never fired.

In Claude Managed Agents (beta), that second model is the advisor, and a consultation emits no `agent.tool_use` events. It runs in its own thread under the reserved name `anthropic.advisor`, which is the value to match on the session's event stream:

| Event | Field | Go and C# | Java and PHP |
| --- | --- | --- | --- |
| Thread lifecycle events, such as `session.thread_created` | `agent_name` | `AgentName` | `agentName` |
| `agent.thread_message_received`, carrying the advice | `from_agent_name` | `FromAgentName` | `fromAgentName` |

The Go monitor compares `AgentName` to see a consultation start and end, and `FromAgentName` to catch the advice itself. Advisor models aren't available on Amazon Bedrock.